**Q: We route customers eligible for zero data retention through their own Claude Console workspace for Covered Models. That workspace already separates them, so I figured there's nothing customer-specific to send. Correct?**

Not quite. Choosing the workspace is only part of routing. A platform offering zero data retention (ZDR) on Covered Models also sends the customer's user profile ID with every request it makes on that customer's behalf. In addition, you mark eligible customers on their profiles. The user profile ID goes on each customer's requests, while the eligibility marking is for the customers you confirmed are eligible for ZDR. These steps belong to the Legacy ZDR setup for eligible platforms, not to Enterprise Frontier Safeguards (EFS).